Suppose that none of your checkout's remotes points to a GitHub host where the GitHub CLI (`gh`) has a sign-in. That is one situation in which Claude Code's pull request commands, `/ship` and `/steward`, report `gh couldn't tell me about a pull request here`. A GitHub Enterprise user fixes it by running `gh auth login --hostname HOST` in the shell. Because other causes exist, read the parenthesized words, which name the failure, and use this shell command to get `gh`'s own error:

```bash
gh pr view
```